A school administrator is drafting a weekly staff update with two parts, one on timetables and one on exams. She would like a title over each part and a dividing line between them. Neither habit carries over from standard Markdown to Slack. The slack-messaging skill in the partner-built Slack plugin (anthropics/knowledge-work-plugins) warns against `## headers`, because Slack does not support Markdown headers, and against `---`, because Slack does not render horizontal rules.

For titles, the skill's substitute is `*bold text*` on its own line, using the single asterisks of mrkdwn, Slack's own markup syntax:

```
*Timetables*
Room changes start on Monday.

*Exams*
Seating plans are ready.
```

She leaves the dividing line out. The skill's structure advice is to separate distinct thoughts with blank lines, as the example does.